Nine to twelve months is Anthropic's planning estimate for a high-risk trading or advisory agent, the category covering portfolio management and trade execution. Service chatbots and account opening count as medium-risk customer-facing use cases and are estimated at 6-9 months, while research assistants and back-office automation are low-risk internal agents estimated at 4-5 months. These ranges, sorted by risk, come from Anthropic's financial services guide to building autonomous AI agents.